A heading inside a Slack message can't be made with Markdown's `## headers`, because Slack has no support for them. The substitute is a line that contains only `*bold text*`, using single asterisks. A `---` divider fails too, as Slack doesn't render horizontal rules. Both points sit on the list of common mistakes in the `slack-messaging` skill, which belongs to the partner-built Slack plugin in the anthropics/knowledge-work-plugins GitHub repository.